**If a page trips the injection classifiers on Claude's browser use tool, what happens next? Our nightly job has nobody watching it.**

When the classifiers identify a potential prompt injection in browser output, they steer the model (any supported one, for example `claude-sonnet-5-6`) to check whether the instruction really came from you before acting on it.

That extra layer isn't ideal for every use case, and workloads without a human in the loop, like your nightly job, are one example. To opt out and turn it off, contact support at https://support.claude.com/en/. Whether or not you opt out, keep your own precautions in place: an isolated browser, a domain allowlist, and URL scheme checks.